A student writing her first automation for Claude Code wants Claude told, after a tool runs, that a file is generated. She has seen sample responses with fields at the top level and others nested, and can't tell where hers belongs.

Her script is a hook, and the JSON object it prints supports three kinds of fields. Universal fields, such as `continue`, are accepted by every event. Top-level `decision` and `reason` are used by some events to block or provide feedback. The third kind is `hookSpecificOutput`, a nested object for events that need richer control. It requires a `hookEventName` field set to the event name.

Text for Claude travels in `additionalContext`, inside the nested object:

```json
{
  "hookSpecificOutput": {
    "hookEventName": "PostToolUse",
    "additionalContext": "This file is generated. Edit src/schema.ts and run `bun generate` instead."
  }
}
```